**Q: I figured the enterprise-search plugin applies one fixed relevance formula to every result. Is that how the ranking works?**

No, the weights shift with the query type. The search-strategy skill in Anthropic's enterprise-search plugin (anthropics/knowledge-work-plugins) scores each result on four factors:

| Factor | Decision | Status | Document | Factual |
|---|---|---|---|---|
| Keyword match | 0.3 | 0.2 | 0.4 | 0.3 |
| Freshness | 0.3 | 0.4 | 0.2 | 0.1 |
| Authority | 0.2 | 0.1 | 0.3 | 0.4 |
| Completeness | 0.2 | 0.3 | 0.1 | 0.2 |

Freshness weighs most for Status queries, keyword match for Document queries, and authority for Factual queries. For Decision queries, keyword match and freshness tie at 0.3.